A game studio uses the Claude API to write quest dialogue, and its eval shows one failure rate. The developer assumes the prompt is weak, then opens a few zero-scored cases and finds a timed-out run, a declined request and a serving error among them.

One rate hides such a mix. When zeros have different causes, the final report of an eval hill-climb (`/claude-api hillclimb`, the loop that reruns a fixed eval after each change) includes a failure taxonomy, a count of failures by cause. It gives the number of refusals, the number of harness or serving errors, and the number of timeouts, and sets them against genuine capability misses, where the task was attempted and done poorly. The harness is the code that runs the eval. The studio's developer assigns each failed attempt one class and reports the counts separately.